Code running in a sandbox on a self-hosted Claude Managed Agents server can force-stop the sandbox's work item, and a force-stopped work item is one way a sandbox survives an agent pause. Another is a worker losing contact with the server, and a third is a session that is terminated, archived or deleted. In any of these situations the sandbox may still be running once the agent's status reads `paused`.